An ask setting on a tool does not prompt anyone when a mod or a settings hook makes the call in Claude Code's HIPAA handling: the tool just runs. Only calls that fall under the three refusal rules are affected, and all others go through unchanged, with no card displayed and no call placed on `$`, the object hook functions receive first. A failing hook is backed by a `.catch` that refuses the same callers and passes the same callers. This is how the `hipaa-default` mod behaves outside its rules.